The office administrator who handled Claude access questions at a law practice has moved to another department, yet members' account pages still list her email as the person to ask. A partner who is an Owner of the firm's Team organization needs to point people to her replacement.

Her address appears because she was set as the internal help contact, the person or team members contact about access, seats, and features the organization manages on Claude Team and Enterprise plans. To change it, a Primary Owner or Owner edits the fields in the Internal help contact section and saves again. The partner replaces the address in Email, updates Name (optional) with the new administrator's name, and clicks "Save changes." Since no confirmation email is sent, he should check the new address before saving. The change doesn't affect anyone's role or permissions.